A platform engineer named Dana planned to write a script that would give each of five departments one shared monthly amount of Claude spend. She can't automate it: pooled group budgets in Claude Enterprise aren't available through the Admin API yet, so they are set in the admin interface.

A pooled budget is one monthly amount that every member of a group draws from. For a group that already has a spend limit, the steps are:

1. Go to Organization settings > Usage > Spend limits > By group/tier.
2. Open the group's menu and select "Edit limit."
3. Set a Monthly pooled budget.

A Member monthly limit is optional. For a department whose group has no spend limit yet, Dana clicks the add button on the same tab and sets the pooled budget while adding the group.